`iss` and `state` arrive on the redirect that `auth.claude.com` issues once a customer has approved your app in Linked billing, the Claude Platform beta for billing Claude API requests to a customer's Claude organization. An `iss` of `https://identity.anthropic.com/users` tells your back end that Claude sent the callback. A `state` identical to the value you stored before the approval tells it that the same browser has returned. Both checks are mandatory: when either value is absent or different from what you expect, stop handling the callback.